**Getting back to Stage 1 behavior in the warmup**

Stage 1 behavior from the guided demo can be recreated in the `00-warmup` breakout of Anthropic's agent-sdk-workshop repository by following the suggested experiments in order. First drop `"memory"` from `TOOL_CATEGORIES`, which aims at Stage 2. Next leave the agent with no sub-agents and run `./workshop breakout 00-warmup` again. The setting to clear for that second edit is `SUBAGENTS`, where the agent's sub-agents are picked.